A developer built a chat alert that fires whenever someone touches the organization setting that lets Claude usage reports name individual people. The team complains that several alerts arrived although nothing had changed.

The alert listens for `claude_insights_attribution_setting_updated` in the Compliance API feed (GET `/v1/compliance/activities`), which records an organization admin writing the Smart Reports setting for the rendering that attributes findings to identified members. Every write produces an event, even one that stores the value the setting already had. Two optional, nullable booleans tell the cases apart: `previous_value` is the setting just before the write, and `current_value` is the setting just after it.

```json
{ "type": "claude_insights_attribution_setting_updated",
  "previous_value": true, "current_value": true }
```

Equal values like these mean no change. The developer should alert only when the two differ, and handle null or missing values.